A researcher who still needed two older Claude models after June 15, 2026 could request ongoing access through the External Researcher Access Program. For other developers, all Claude API requests to them began returning an error, and the recommended upgrades were Claude Opus 4.8 and Claude Sonnet 4.6. The models retired that day were, respectively, Claude Opus 4 (`claude-opus-4-20250514`) and Claude Sonnet 4 (`claude-sonnet-4-20250514`).